# Troubleshooting: a busy Claude Tag channel shows $0.00 on the usage page

**Symptom.** Your team works with Claude in a Slack channel every day through Claude Tag, yet the usage page at `claude.ai/admin-settings/usage/claude-tag` reports $0.00 of spend for that channel.

**Likely cause.** A promotional credit is covering the usage. The usage page leaves covered usage out of its count, so it appears there as $0.00.

**Fix.** Open `claude.ai/analytics/claude-tag`, the Claude Tag section of the Analytics dashboard, find the **Spend by channel** table, and read the **List price** column. That column gives each channel's list-price spend for the current month with the covered usage included.

**Related problems**

- *The analytics page has nothing to edit.* This is expected, because the page is read-only and has no controls. It reports total spend, projected spend, spend by channel, and spend by kind of work for the period you pick.
- *A colleague can't open the analytics page.* It opens for anyone who has permission to view the Analytics dashboard, so check that permission.
- *No spend limit appears in Claude Tag admin settings.* Limits live on the usage page, which is separate from the admin settings at `claude.ai/admin-settings/claude-tag`. An admin uses the usage page for the organization-wide spend limit, the default spend limit for channels, and per-channel limits, and it also shows each channel's spend against its limit.
- *The usage page isn't available at all.* Organizations that bill through a reseller don't have this page.